`span.outcome_evaluation_ongoing` is a heartbeat event in Claude Managed Agents (beta). It is emitted while the grader, the evaluator that checks an outcome's artifact against its rubric, is running. The grader's internal reasoning is opaque, so the event tells a listener only that the grader is at work:

```json
{
  "type": "span.outcome_evaluation_ongoing",
  "id": "sevt_01ghi...",
  "outcome_id": "outc_01a...",
  "iteration": 0,
  "processed_at": "2026-03-25T14:02:10Z"
}
```